Fatima keeps the books for a veterinary group and has a calendar reminder that just says "check if Claude rolled over." She would prefer a record showing that the subscription continued, on what plan, and whether it is billed by the month or the year.

For that, the Claude Compliance API offers the `subscription_renewed` activity, recorded when a subscription is renewed. Her IT colleague can retrieve it from the activity feed:

```
GET /v1/compliance/activities?activity_types[]=subscription_renewed
```

Two fields hold the details Fatima wants. `billing_interval` is the billing interval, for example monthly or annual. `plan_type` is the plan type being renewed into, for example team. Both are optional strings that can be null, so a renewal may appear in the feed without either value, and any report built on them should allow for blanks.